**Where do I get an `org:admin` token?**

I'm new here. I read that fetching a federation issuer from the Claude API needs an OAuth access token with the `org:admin` scope, but I have no idea where one comes from.

**Answer:** There are two routes. One is to log in with the scope requested:

```bash
ant auth login --scope org:admin
```

The other is a workload identity federation (WIF) rule. A token from either route can authenticate the beta Get Federation Issuer endpoint, `GET /v1/organizations/federation_issuers/{federation_issuer_id}`, which returns a registered external OIDC identity provider. An Admin API key is no substitute, since that endpoint doesn't accept one.